The `materiality` field, as handled by the `/matter-update` skill in Anthropic's litigation-legal plugin, holds one of four values for each matter: `reserved`, `disclosed`, `monitored` or `none`. When the event being logged is substantive, meaning new facts, a key document or a merits ruling, the skill has Claude display the value now on record, list the four options and ask whether to change it. Its prompt reads: "This event is substantive. Does it push `materiality`? Current: `[current]`. Options: `reserved / disclosed / monitored / none`. Change?"